**Q: Examples of YELLOW deviations in `/review-contract`?**

The skill, from the Legal plugin in Anthropic's knowledge-work-plugins repository, gives four examples of YELLOW (Negotiate) clauses, meaning terms outside the organization's standard playbook position but still negotiable:

- A liability cap of 6 months of fees where the standard is 12 months, which is below standard but negotiable.
- Unilateral indemnification for IP infringement where the standard is mutual, a common market position that the organization does not prefer.
- Auto-renewal with 60-day notice where the standard is 90 days.
- Governing law in a jurisdiction that is acceptable but not preferred.

Each of these calls for attention and likely negotiation, and none of them calls for escalation.